**Q: What insurance details should I gather before running the litigation-legal in-house interview?**

The insurance profile question in Pillar 1 (Risk calibration) of the in-house path of the `/cold-start-interview` skill (litigation-legal plugin, anthropics/claude-for-legal) captures five things:

- Lines in force: D&O (directors and officers), EPL (employment practices liability), Cyber, and GL/E&O (general liability / errors and omissions)
- Carriers
- Limits
- Retentions
- Tendering protocol, meaning how matters are tendered to insurance

The skill allots 1–2 minutes to it. It is one of the structured questions that Claude walks through when you haven't shared an existing risk-calibration memo, reserve-policy document or outside-counsel billing-guidelines doc.